**Taking charge of which signing keys Anthropic trusts**

An operator who wants explicit control over key rotation can hand Anthropic the issuer's public keys directly. The same approach serves air-gapped setups and self-managed Kubernetes clusters whose issuer URL is cluster-internal. The cost is upkeep: after each rotation at the identity provider, the registered keys must be replaced by hand, or every Claude Platform token exchange fails its signature check. In Workload Identity Federation this is `inline` mode, which takes only the JWKS's `keys` array, not the enclosing object:

```json
{ "type": "inline", "keys": [...] }
```